**Q: I need to rerun an old experiment on a Claude model that's been retired. Is it gone for good, or can the free researcher program bring it back for me?**

It may still be reachable, but not through that program. In special cases, Anthropic supports API access to certain retired models, meaning models that are no longer generally available. You request this access with a dedicated form: https://docs.google.com/forms/d/1O2Om9t4CQoLKHQew7XguQYKrPGS8-sCmK42KNXcwn3k/edit. This route is separate from Anthropic's External Researcher Access Program, which grants free API credits for the standard model suite to AI safety and alignment researchers. Standard API pricing applies to retired model access. Only certain retired models are supported, and only in special cases.